A backend developer spots a faint line under one of Claude's tool calls in his terminal, and the action never ran. His teammate remembers a red error in the same situation, so he isn't sure they are looking at the same problem.

```text
Not run · auto mode's check had no usable answer
```

In an interactive Claude Code session, this dim row appears when the model that auto mode uses to classify actions is unavailable. It stands in for the longer `temporarily unavailable` message. The row can also replace a message saying the server gave no verdict or, outside a remote session, one starting `Auto mode could not evaluate`. Since it covers several causes, he should press `Ctrl+O` to open the transcript viewer and read the underlying message.

His teammate's memory fits an older release: before v2.1.296, the message appeared as a red error.